Racing a thesis deadline, Beatriz keeps checking how much of her Claude Code allowance is left. On her old install, a check sometimes returned an error screen with no numbers at all, so she started copying the figures onto a sticky note whenever they loaded.

The `/usage` command now keeps that fallback for her. Claude Code 2.1.208 (July 14, 2026) changed `/usage` so that, when the usage endpoint is rate-limited, it shows the last-known usage bars with an "as of" note instead of an error screen.

Beatriz checks `claude --version`, updates to 2.1.208 or later, and runs `/usage` as before. When the "as of" note appears, she reads the bars as an earlier reading and not a live one, so her recent work may be missing from them.